Unnecessary roadblocks in governance processes are something enterprise leaders should check for when they begin adopting AI, in the view of an executive at the healthcare technology company Epic. He offered this as the second of two pieces of advice and condensed the whole of it into two steps: begin with leadership, then open the door to exploration. The speaker was Seth Hain, SVP of R&D, in conversation with Anthropic at "The Briefing: Enterprise Agents."